**How do I make `ant` run as the same identity as my app?**

*My app builds a Google credentials object in code and gives it to the SDK. For quick tests against Claude Models on Google Cloud (Anthropic managed), I'd like the `ant` CLI to use that object too. Which flag?*

No flag exists for it. When `ant` calls this offering, its token always comes from Application Default Credentials (ADC), Google's standard credential lookup. The CLI accepts neither a Google credentials object nor a token provider; those options belong to the SDK clients.

To control the identity, set up ADC itself. For example, run `gcloud auth application-default login`, set `GOOGLE_APPLICATION_CREDENTIALS` to a service account key file's path, or configure service account impersonation.